**Two replacements inside a merging update**

An agent update in the Claude Managed Agents beta normally preserves omitted `multiagent` settings when the saved block and the request are both of type `multiagent_20261001`. Two things are swapped out whole even then. First, a list of agents sent under `subagents` or `workflows` overwrites the saved list, so adding one agent means sending every entry to keep in `predefined_agents`. Second, a setting that arrives with a different `type` discards the saved setting, and its unspecified fields fall back to defaults. An example of such a value is `{"type": "disabled"}`.